# Questions and answers: SPIRE on Kubernetes with the Claude API

These answers concern pods that use SPIRE-issued JWT-SVIDs (signed tokens holding a SPIFFE workload ID) with Anthropic's Workload Identity Federation.

**Which selectors usually identify a pod?**
Namespace and Kubernetes service account are the typical pair. This command registers the `worker` service account in the `inference` namespace:

```bash
spire-server entry create \
  -spiffeID spiffe://prod.example.com/ns/inference/sa/worker \
  -parentID spiffe://prod.example.com/spire/agent/k8s_psat/prod-cluster/NODE_UID \
  -selector k8s:ns:inference \
  -selector k8s:sa:worker
```

**What replaces `NODE_UID`?**
Substitute the UID of the node, which `kubectl` prints:

```bash
kubectl get node <node-name> -o jsonpath='{.metadata.uid}'
```

**Is the command line the only way to register?**
No. Where spire-controller-manager is running, a `ClusterSPIFFEID` custom resource can declare the registration entry.

**Who fetches the token?**
spiffe-helper can, as a sidecar container. It connects to the SPIRE Agent socket, obtains a JWT-SVID for the audience you configure, writes the token to a file, and replaces it ahead of expiry. Daemon mode is on unless you change it.

**How does the token get from the sidecar to the application?**
Both containers mount one `emptyDir` volume at `/var/run/secrets/anthropic.com`. The application container learns the file's location from `ANTHROPIC_IDENTITY_TOKEN_FILE=/var/run/secrets/anthropic.com/token`.

**Why set `medium: Memory` on that volume?**
The SVID is a bearer credential, and a memory-backed volume means it is never written to the node's disk.

**Where is the SPIRE Agent socket mounted?**
It comes from the host and is mounted into the spiffe-helper sidecar.